Lucía is scheduling a change window to deploy Claude Desktop on 3P with Amazon Bedrock, and her team has not yet decided how users will authenticate. She wants to know whether the AWS work has to be repeated for each option and what access to request from the cloud team.

The AWS setup is performed once, whichever authentication approach the organization chose. To carry it out, Lucía needs an AWS role with three capabilities. It must be able to use Amazon Bedrock, it must be able to manage IAM Identity Center, and it must have the AWS Marketplace permissions listed in [AWS's model access documentation](https://docs.aws.amazon.com/bedrock/latest/userguide/model-access.html#model-access-permissions). She can ask for a role with all three before the window opens.